### Working on without a lost server's tools

Claude carries on with its work, minus one server's tools, when a remote Model Context Protocol (MCP) server disconnects mid-session and five reconnection attempts in a row are unsuccessful. The tools stay unavailable until that server is connected again. Further retries can follow for roughly a day, provided that the server uses HTTP or SSE and that the final failure was transient, as a timeout is. This is how Claude Code behaves in Agent SDK sessions and in non-interactive runs started with `claude -p`.